**The By product table and background requests**

The **By product** table on the Claude for Government Analytics page attributes usage to products such as Claude Desktop and Claude Code. Release 2026.11.10.1 changed it, along with the Organization Analytics connector, to count Claude Desktop's automatic chat titles and similar background requests under Claude Desktop instead of Claude Code. The change did not reach back: earlier usage kept its original product.